**Old signatures after the switch date**

Checkpoints signed before a planned key change do not expire when Anthropic starts signing the beta Access Transparency transparency log with a new key. Archived ones can still be checked because the verifier key set retains earlier keys. Saved ones can still anchor the next append-only proof, which is indifferent to the signer of the starting checkpoint. You also get warning: a minimum of 30 days before the switch date, the rotation appears in the published key fingerprints.